**Where does Anthropic's Small Business plugin get the wording for its offer letters? Does it write each one from scratch?**

It works from a template. The job-post-builder skill in the Small Business plugin, published in the GitHub repository anthropics/knowledge-work-plugins, includes a reference file named offer-letter-template.md. That file is the base template for the offer letter, which is a .docx document. It is full of bracketed fields such as `[CANDIDATE FULL NAME]`, `[JOB TITLE]` and `[PROPOSED START DATE]`. Each field is either replaced with its actual value or left as a placeholder for the user to fill in. Any placeholder that remains has to be marked clearly, so that anyone looking at the letter can see what still needs completing before it is sent.